**Availability of Enterprise Frontier Safeguards (EFS)**

Enterprise Frontier Safeguards (EFS) is rolling out in phases, and the rollout is to eligible customers. EFS is Anthropic's combination of zero data retention (ZDR) and safeguards for detecting misuse. Companies can now apply through the form in the Verification Portal. Anthropic refers customers who want more information to their account team.